A bowling league's scoreboard project has the Claude API write scoring functions, and four unit tests decide whether each one counts as correct. Every prompt variant passes, which leaves the developer unsure whether the variants are all good or the tests are weak.

A quick experiment answers that. In a test-based grader, where tests turn an output into a score, leniency is exposed by a deliberately wrong but plausible answer. The developer writes a scorer by hand that handles ordinary frames, spares and strikes properly but ignores the bonus balls in the tenth frame, then runs it through the same tests. It should fail. If it passes, the tests are not thorough enough to catch wrong answers, and the eval's pass rate says little. She would then add cases for tenth-frame bonuses and confirm that the flawed scorer now fails.